**The built-in `gh api` in cloud sessions**

The built-in `gh api` in Claude Code cloud sessions became stricter about hosts in version 2.1.290 (October 5, 2026). A host other than github.com set in `GH_HOST` or `GH_REPO` was refused from then on. To reach such a host, use `--hostname` or a full URL. The command also began noting requests to other hosts on stderr.